**Measuring whether a skill works, by the numbers**

Run 10-20 queries that should trigger a skill and count how often it loads on its own; the target is 90%. Repeat one task with the skill enabled and disabled, comparing tool calls and total tokens consumed. Watch MCP server logs during test runs for retries and error codes, aiming at zero failed API calls per workflow. These three checks are the quantitative metrics in Anthropic's guide to building skills for Claude, which presents them as aspirational, approximate benchmarks and not as exact thresholds.